**Add Workspace To Service Account on an existing member**

Add Workspace To Service Account (`POST /v1/organizations/service_accounts/{service_account_id}/workspaces`, a beta Claude API method) also handles the case where the service account is already an explicit member of the target workspace. In that case the account's `workspace_role` is replaced with the value supplied in the request. If an account is an explicit member as `workspace_developer` and the request sends `workspace_user`, its role in that workspace becomes `workspace_user`.